Someone who authenticates with gcloud application-default credentials can retrieve one version of a skill by passing the gcloud access token in the `Authorization` header. Project and workspace are written into the URL itself, using `$ANTHROPIC_GOOGLE_CLOUD_PROJECT` and `$ANTHROPIC_GOOGLE_CLOUD_WORKSPACE_ID`:

```bash
curl https://claude.googleapis.com/v1/projects/$ANTHROPIC_GOOGLE_CLOUD_PROJECT/locations/global/workspaces/$ANTHROPIC_GOOGLE_CLOUD_WORKSPACE_ID/invoke/v1/skills/$SKILL_ID/versions/$VERSION \
    -H 'anthropic-version: 2026-10-21' \
    -H "Authorization: Bearer $(gcloud auth application-default print-access-token)"
```

This is how the Claude API's Get Skill Version endpoint is called on Google Cloud (Anthropic managed).